Priya has just taken over IT administration at a logistics firm. Her predecessor left no notes, and she wants to know two things about the firm's organization on the Claude API: which network addresses have been approved, and whether that approval list is currently in force.

One beta endpoint, Get IP Allowlist, answers both questions. An IP allowlist is the organization's list of IP address ranges, and enforcement is the separate matter of whether that list is being applied. She sends:

```
GET /v1/organizations/ip_allowlist
```

The call retrieves the organization's IP allowlist along with whether it is enforced. Changing the list is a different operation, Replace IP Allowlist, which uses the same path with `POST`. For taking stock of the current state, the `GET` request is the one Priya needs.